**My agent did something strange partway through a long run on Claude Managed Agents. How can I see what happened?**

Open the session in the Claude Developer Console. It offers a native visual timeline view of your Claude Managed Agents sessions, along with a debugging experience for examining any transcript in depth.

This built-in observability console records every event. You can scrub the timeline, open any individual step, and read its raw payload. The view is possible because a session, meaning one run of an agent, is already a record of events, with each model call, tool call, and result appended to a log as the agent works.